`model_changed` is a `cache_miss_reason` type in Claude API cache diagnostics, the feature that compares a request with the previous one. It means the `model` value is different from the one in the earlier request, for example because a router, an A/B test or a fallback selected another model. The prompt cache is per-model, and the fix is to hold the model constant within a cached conversation.